Two colleagues at a public library disagree about training. Hana has barely touched an AI tool and fears that any course will be over her head. Devon uses one daily, keeps a long file of clever prompts copied from social media, and assumes that a foundations course has nothing for him.

Both are in the intended audience for "AI Fluency: Framework and foundations," the open online course on Claude Academy. Its stated goal is to make AI Fluency accessible and useful to everyone, no matter their stage of AI expertise. It also aims past Devon's file: the purpose is to help people interact with AI effectively and responsibly, beyond just "cool prompts." Hana and Devon can take the same course and learn the same four competencies, which are Delegation, Description, Discernment, and Diligence.